For most of a conversation, a smart-home assistant lets Claude decide whether to call a tool. At "goodnight" the app changes `tool_choice`, and that one request fails with a 400 although every earlier turn worked.

The app sends only new messages through a message thread, the Messages API beta (header `message-threads-2026-08-12`) that stores a conversation server-side for a short time. `tool_choice` is one of a thread's fixed fields, like `model` and `thinking`. Altering any of them partway through returns a 400 `thread_fingerprint_mismatch`, and the error names the fields that differ.

An existing thread can't take the new value, so the app starts another one. It sends the full conversation from its own copy, with `system`, `tools`, the new `tool_choice` and `"thread": {"type": "create"}`, then continues from that response's `id`.